**Making the skill folder the top level of the archive**

An uploaded Claude skill needs its directory at the top of the ZIP, so where you start compressing matters. In any archiving tool, select the whole skill folder (the one containing `SKILL.md`) rather than its contents. At a command line, move to the folder one level above the skill directory before creating the archive. For a skill directory named `my-skill`, on macOS, Linux, or another system that has the `zip` command, the command to run from that parent folder is:

```bash
zip -r my-skill.zip my-skill/
```